A team lead at a university is deciding whether a new assistant for course catalogs and reading lists needs to show its sources. Some of her developers call it extra work; others say students will not trust unsourced answers.

Citations in the Claude API, which let Claude show where in a provided document each piece of information comes from, are particularly valuable in four cases:

- users need to verify information for accuracy
- the documents are authoritative ones that users should be able to reference
- transparency about information sources is critical to the application
- users might want to explore the broader context around specific facts

Her project matches several: the catalog is authoritative, students check requirements, and readers may want more context. The team enables the feature by adding a `title` and `"citations": {"enabled": True}` (Python) to each document block.